# Troubleshooting: a Claude Code session did not go as expected

A disappointing Claude Code session almost always matches one of four symptoms. Each has its own cause and its own remedy, so identify the symptom before changing anything.

**Symptom 1: Claude built the wrong thing, or relearns the same fact in every session.**
The result differs from what you had in mind, or each new session begins with Claude rediscovering something it worked out before. Claude is missing information that it cannot get from reading the repository. Tell Claude what it can't see.

**Symptom 2: Claude reported the task as done, but it wasn't quite finished.**
The usual cause is that Claude had no way to check its own work. Give Claude a check to run.

**Symptom 3: Claude did something forbidden, or skipped something mandatory.**
An action that must never happen in this repository happened, or a step that must always happen was left out. A prompt alone cannot guarantee either kind of rule. Enforce the rule through configuration that Claude Code itself applies.

**Symptom 4: The result was right but cost too much.**
The task consumed more time, more tokens or more permission prompts than it was worth. The work itself needs no correction. Change a default.

| What you saw | What to do |
| :- | :- |
| Wrong result or repeated rediscovery | Supply the missing information |
| "Done" came too early | Provide a check |
| An absolute rule was broken | Enforce it in configuration |
| Correct but expensive | Change a default |